# Code review: a thinking budget in a service headed for several platforms

A pull request adds extended thinking, the legacy mode that gives Claude a token budget for reasoning, to a Python service. It calls the Claude API today, and the team intends to reach Claude through cloud platforms later.

```python
client = anthropic.Anthropic()

response = client.messages.create(
    model="claude-haiku-4-5",
    max_tokens=16000,
    thinking={"type": "enabled", "budget_tokens": 10000},
    messages=[{"role": "user", "content": prompt}],
)
```

**Model choice: approved.** Claude Haiku 4.5 has extended thinking available on the Claude API, along with Claude Opus 4.5 and Claude Mythos Preview. It alone keeps that status everywhere the feature is offered: Amazon Bedrock, Amazon Bedrock (bedrock-runtime), Claude Platform on AWS, Anthropic managed and Google managed Claude Models on Google Cloud, and Microsoft Foundry under either hosting.

**Proposed swap to `claude-sonnet-4-6`: please reconsider.** The Claude API marks extended thinking as deprecated on Claude Sonnet 4.6 and on Claude Opus 4.6. Changing platform would not improve the status. Those two models are also deprecated for the feature on bedrock-runtime, Claude Platform on AWS, both Google Cloud offerings and Foundry hosted on Anthropic.

**Proposed swap to Claude Opus 4.5: depends on the target.** Amazon Bedrock (the offering other than bedrock-runtime) and Foundry hosted on Azure support a thinking budget on Claude Haiku 4.5 only.

**Budget values: fine.** The value 10000 is above the 1,024-token minimum and below `max_tokens` of 16000.

**Follow-up.** Open a ticket for the migration path, since extended thinking is deprecated. On a model with adaptive thinking, the move is to remove the budget, set the type to `"adaptive"` and pick an effort level.